Priya leads the backend team at a food-delivery startup. Each morning she scrolls through a long list of production errors, trying to decide which few deserve the team's attention, and she would rather start the day with a ranked one-page summary.

The Sentry triage quickstart, found at `managed-agents/sentry` in the anthropics/claude-quickstarts repository, produces that summary. It is a scheduled Claude Managed Agent, meaning an agent that Anthropic runs, with server-side sessions and sandboxed tools. The agent reaches Sentry through Sentry's hosted MCP server and ranks the issues from the last 24 hours. When Seer is available, it also asks Seer for root-cause analysis and remediation guidance. The result is a single page named `TRIAGE_REPORT.md`, which the agent writes to `/mnt/session/outputs/`.